**Q: New to MCP here. When the API behind my Python tool doesn't answer, how do I let the model know that something broke?**

Raise a `ToolError` with a message that describes the failure. The Python weather server in the Model Context Protocol (MCP) tutorial does this after a failed request to the weather service:

```python
forecast_data = await make_nws_request(forecast_url)

if not forecast_data:
    raise ToolError("Unable to fetch detailed forecast.")
```

`make_nws_request` is the tutorial's helper for calling the National Weather Service API, and it returns `None` when a request fails. The `ToolError` reaches the client as a tool result marked as an error, which lets the model see what went wrong. An empty but valid answer is a different case: the tutorial's `get_alerts` tool treats a state with no alerts as an empty list and raises nothing. Python MCP SDK 2.4.0 or higher is required.